Lena is styling an inventory checker that runs inside Claude, and she guesses at a variable called `color-text-error` for out-of-stock items. That name is not among the tokens, and she wants to know the real naming scheme.

Her checker is an MCP App, an interactive interface in Claude's conversation, and it receives color tokens from the host client as CSS custom properties. The families `color-background-*`, `color-text-*`, and `color-border-*` each come in the same ten variants: `primary`, `secondary`, `tertiary`, `inverse`, `ghost`, `info`, `danger`, `success`, `warning`, and `disabled`. Combining a family with a variant gives a name such as `color-background-primary` or `color-text-danger`.

The variant Lena needs is `danger`:

```css
.out-of-stock {
  background: var(--color-background-danger);
  color: var(--color-text-danger);
  border-color: var(--color-border-danger);
}
```

She can use `warning` for low stock and `success` for items in stock. The `color-ring-*` tokens are a separate family with only seven variants.